**Q: Should my server-side code also send `anthropic-dangerous-direct-browser-access: true` to the Claude API, just to be safe?**

Normally there's no need. The rule that demands this header applies only to requests that include an `Origin` header. Browsers add `Origin`, and server-side HTTP clients normally don't.

The same condition governs the block that some organization and workspace settings, such as legacy zero data retention (Legacy ZDR) and HIPAA readiness, place on browser requests: it affects only requests that include `Origin`.

Watch for one case. A back end that forwards a browser's request as it is keeps that `Origin` header, and the Claude API then treats the call as a browser request.